**Mock data in the SRE agent breakout**

The SRE agent breakout of Anthropic's `agent-sdk-workshop` runs on mock data of five kinds:

- **Service status** covers health state, dependencies and recent deploys.
- **Alerts** list recent fires.
- **Metrics** are generated time-series data.
- **Runbooks** include RB-001, which matches the checkout incident.
- **Past post-mortems** let the agent check whether the problem has happened before.